plugin-dev, whose README is titled "Plugin Development Toolkit", is a plugin in Anthropic's `claude-plugins-official` GitHub repository. It sits at `plugins/plugin-dev`, inside the `/plugins` folder that holds plugins developed and maintained by Anthropic. The toolkit helps developers build Claude Code plugins, and its README describes it as offering guidance on four areas: hooks, MCP (Model Context Protocol) integration, plugin structure and marketplace publishing.